A helper function that assembles Skill entries for Claude has a short checklist. It must always write `type` and `skill_id`, it writes `version` only when one is wanted (that optional field pins a specific version), and it stops at 20 entries, the maximum per request. The finished list becomes `skills` inside the `container` parameter, which is how the Claude Messages API receives Agent Skills (folders of instructions, scripts, and resources run through the code execution tool). The smallest form, in Python:

```python
container={"skills": [{"type": "anthropic", "skill_id": "xlsx"}]}
```